An escape-room company generates puzzle hints from a Python server and a C# kiosk app. Both retry declined Claude requests on a backup model. A developer used to TypeScript looks for a request option that accepts the retry component's state object and finds none listed for either language.

In these two SDKs, the state of the client-side refusal fallback middleware (beta) is passed by opening a block around the calls. Python's `BetaRefusalFallbackMiddleware` uses a `with` statement on a directly constructed state:

```python
state = BetaFallbackState()
with state:
    ...  # beta Create a Message calls
```

C#'s `BetaRefusalFallbackHandler` gets its state from a `Create()` method and a `using` block:

```csharp
var state = BetaFallbackState.Create();
using (state.Use())
{
    // beta Create a Message calls
}
```

The Python block takes the state itself, while the C# block takes the result of `state.Use()`.